Screen reader mode is an opt-in feature of Claude Code that swaps the visual terminal interface for plain, linear text. The usual boxes, progress animations, and in-place redraws give way to labeled lines, which a screen reader such as VoiceOver or NVDA reads in order. While the mode is on, a user can carry a full conversation with Claude, approve tool permissions, and review output from start to finish. Because it is opt-in, the mode stays off until the user enables it.